**Q: Everyone on my team has their own AI assistant and we're all faster. So the team is already getting the full benefit, right?**

Not necessarily. What you describe is single-player AI, where each team member uses AI alone. Claude Academy's course "Building effective human-agent teams" compares it to putting on a super suit at work. The suit really does make you faster on your own tasks, so the gains you see are real. The catch is that information can easily get siloed, meaning it stays with one person and the rest of the team never sees it. Individual speed and shared knowledge are separate things, and single-player AI delivers the first while putting the second at risk. The alternative is multiplayer AI, where humans and agents share a space and its context.